**Briefing: the Cobrief plugin for Claude**

Cobrief is a plugin listed in the Claude marketplace on claude.com, at claude.com/marketplace/plugins/cobrief. Its listing describes it in one sentence: "Search European procurement data and manage your tender pipeline."

That sentence names two jobs. The first is search, and its scope is European: the data that a user looks through with Cobrief concerns procurement, the process by which organisations buy goods and services, in Europe. The second is management of a tender pipeline. A tender is a formal invitation to bid for a contract, or the bid made in reply, and a pipeline is the set of tenders that a person or team is working through. The listing's word "your" marks the pipeline as the user's own.

Under the heading "What's included", the listing shows one item, which carries the same name as the plugin. It is labelled a connector, meaning a link from Claude to an outside service, and it connects to mcp.cobrief.com. The name Cobrief therefore refers to two things on the page: the plugin as a whole and the connector inside it.

The listing also carries an "Add to Claude" link, which opens in a new tab.